**Case study: the rollback that changed the repair procedure**

A team ran an unpinned plugin through the Claude Platform Plugins API. One upload returned `503` `registration_pending`, meaning that the files were stored but the skills were not fully registered with claude.ai. After the re-uploads also failed, the team stopped and set `served_version_id` to the previous version, which had worked. The server registered that version's skills again and members could use them. The change also pinned the plugin, and a pin cannot be removed.

Weeks later, members reported that the skills were unusable once more. An engineer looked for a registration status on the version and found none, because no field shows whether registration completed. No `registration_pending` had been logged either, which settled nothing: upload failures of other kinds can leave registration incomplete too.

The engineer first eliminated the two causes that come before registration, namely the version's content scan and the plugin's installation settings. Both were in order. Two attempts then had no effect:

1. Uploading the same files again. That reruns registration on an unpinned plugin, but on a pinned one an upload by itself registers nothing.
2. Setting `served_version_id` to the value that it already held. Choosing the version that is already served registers nothing either.

The working repair combined the two actions on a new version. The engineer took a version freshly uploaded from the same files and set `served_version_id` to it.

The team's runbook now branches on the pin. An unpinned plugin follows the `registration_pending` re-upload steps, and a pinned plugin gets an upload followed by a change of served version.